# Troubleshooting: Enterprise Admin Console settings don't apply in a Claude Code session

**Symptom.** A developer uses Claude Code in the terminal, but the organization's Enterprise Admin Console settings have no effect. Three possible causes follow.

**Cause 1: an earlier Claude apps gateway sign-in.** On a computer with no managed settings, a developer who signs in to the organization while still signed in to a Claude apps gateway keeps running sessions on that gateway. The sign-in prints `Claude Code still uses the gateway at`, and `/status` labels a session that follows a gateway's own settings as `Cloud gateway`.

To fix it:

1. If the developer's own settings set `forceLoginMethod` to `gateway`, remove that key and `forceLoginGatewayUrl` first.
2. Run this in the terminal:

   ```bash
   claude auth logout
   ```

3. Sign in to the organization again.

Setting `forceLoginOrgUUID` limits this case. The **Allow sign-in from Claude Code in terminals and IDEs** switch does not stop such a session.

**Cause 2: a personal Claude account.** Signing in with their own account ends the organization sign-in, and Claude Code removes its stored copy of the console settings. `forceLoginOrgUUID` limits this, while `allowedAdminConsoleOrgUUIDs` doesn't. Even on a computer that requires the organization sign-in, a claude.ai login still starts sessions on the Anthropic API without the organization's settings.

**Cause 3: an old version.** A Claude Code version that doesn't have the organization sign-in ignores both the console settings and `enforceAnthropicSignIn`. Setting `requiredMinimumVersion` in the computer's managed settings limits this. Leave that key unset on any computer that also runs Claude Desktop on your provider.